**How do I turn on code execution in a Claude Messages API call? I'm using the Python SDK.**

Add an entry to the request's `tools` array with two fields: a versioned `type` and the name `code_execution`. The code execution tool lets Claude run Bash commands and work with files in a sandboxed container. This request enables it on Claude Opus 5.6:

```python
client = anthropic.Anthropic()

response = client.messages.create(
    model="claude-opus-5-6",
    max_tokens=4096,
    messages=[{"role": "user", "content": "Use the code execution tool to calculate the mean and standard deviation of [1, 2, 3, 4, 5, 6, 7, 8, 9, 10]"}],
    tools=[{"type": "code_execution_20250825", "name": "code_execution"}],
)
```

The version lives in `type`, while `name` is simply `code_execution`. The `code_execution_20250825` version covers Bash commands and file operations, and none of the three current versions needs an `anthropic-beta` header.